**Talk to Claude in Claude Code**

Talk to Claude is the option that starts a voice conversation with Claude in Claude Code on web and desktop. A user selects it inside a session, and the spoken conversation begins from there. According to the claude.com changelog entry that announced it, the voice feature is in beta, and the plans that have it are Pro, Max, Ultra, and Team.